**Attributing sessions to teammates in the legacy usage report**

*We're still on the older Usage and Cost API. Does its usage report include Claude Managed Agents at all, and can I tell which teammate the usage belongs to?*

Yes, Managed Agents (beta) session usage is included in the usage report of the legacy Usage and Cost API. Group the report by `account_id` to get the ID of the member who started the session.

That field covers two kinds of sessions: those started in the Claude Console, and those started with a personal key scoped to a single workspace. Sessions launched with a workspace key or by a deployment are attributed differently. They have a `null` `account_id` and are reported under `service_account_id`.